`FDA-Clinical-Protocol-Template.md`, the clinical trial protocol template in the clinical-trial-protocol skill of Anthropic's anthropics/healthcare repository, tells writers that it is important to incorporate all of its sections into their protocol and to do so in the same order. If a particular section is not applicable to the trial, the writer should still include it and indicate that it is not applicable.